**Listing a plugin that lives in a monorepo**

Suppose a plugin sits in `tools/my-first-plugin` within `your-org/monorepo`, a different repository from your Claude Code marketplace. The entry in `marketplace.json` has to identify both the repository and the folder. You give the repository in `url`, as a git URL or as GitHub shorthand in the form `owner/repo`, and the folder in `path`. The source type for a plugin in another repository's subdirectory is `git-subdir`.

```json
{
  "name": "my-first-plugin",
  "source": { "source": "git-subdir", "url": "your-org/monorepo", "path": "tools/my-first-plugin" }
}
```